**Validating fallback config at deploy time**

*Is there an endpoint our CI can hit to confirm that the backup models we configured for Claude are actually allowed?*

The Models API returns that list. Call `beta/models` with a `server-side-fallback` beta on the request, then read `beta_model_info.allowed_fallback_models` for the model you plan to request. Those are its permitted fallback models, the ones valid in a `fallbacks` list or for redeeming fallback credit.

Watch which beta you send: a `fallback-credit` beta on its own leaves the field out of the response. The lookup is available on the Claude API, Claude Platform on AWS and Claude Models on Google Cloud (Anthropic managed). It gives you the permitted list only, and doesn't reveal the routing that `fallbacks: "default"` uses.